The Code Modernization plugin for Claude Code, listed as `code-modernization` in the `claude-plugins-official` marketplace, helps Claude assess, plan and modernize legacy codebases. It also counts how it is used, with the stated aim of making the next version better. What it sends is limited to whole numbers. Code, file names, system names, paths, prompts and anything else the user typed are never part of those usage counts.